**What a clinic or health plan needs before using Claude with PHI**

Clinics, health plans and organizations that handle health records on behalf of either can't enter protected health information (PHI) into Claude on the strength of a subscription alone. They first need an agreement in place with Anthropic, and the plan matters: it comes with the HIPAA-ready configuration on Claude Enterprise and is unavailable on Claude Team. The agreement is called a Business Associate Agreement, usually shortened to BAA.